# Briefing for engineering leads: the Claude Code ROI guide's reporting and rollout advice

**What it is.** `claude_code_roi_full.md` is a guide by Kashyap Coimbatore Murali, published in the GitHub repository anthropics/claude-code-monitoring-guide, on measuring the return on investment (ROI) of Claude Code. Its closing parts cover automated reporting, in which Claude is asked to merge Claude Code telemetry data with Linear's project management metrics, and organization-wide deployment.

**What a report contains.** According to the guide, a report made from its prompt template has four kinds of content:

- Mermaid visualizations covering tool usage, costs and productivity metrics
- analysis of Linear tickets
- actionable recommendations drawn from usage patterns
- cost breakdowns and ROI calculations

**Where to look.** The repository holds the full prompt, with every metric and detailed instructions, in `report-generation-prompt.md`. A complete generated example is in `sample-report-output.md`.

**How it reaches every developer.** The guide recommends creating a `managed-settings.json` file and distributing it with an MDM (mobile device management) solution or a configuration management tool. It states that users can't disable telemetry under this arrangement, which keeps data collection consistent.

**The guide's own summary.** Its conclusion reduces the work to four steps:

1. Enable telemetry immediately, since even console output yields basic insights.
2. Set up Prometheus for real measurement, because dashboards and queries give the full picture.
3. Track cost metrics and productivity metrics together, as the ROI equation needs both sides.
4. Use automated reporting for regular reviews, letting Claude generate the insights from the data.